**Brief for lookups, extended for analysis**

Consider two messages sent to the same assistant: one asks for a single fact, and the other asks for an open-ended comparison of two system designs. The first will usually come back short and the second long when the model is Claude Sonnet 5, whose response length follows task complexity instead of a preset verbosity. Developers whose product relies on a consistent style or length might have to state that expectation in the prompt.